**If my Inference hooks server takes a while to decide, does Claude carry on without it?**

It waits. For each Inference hooks event, Anthropic holds off until your AI security server (the HTTPS service that answers allow or deny) responds or the verdict timeout elapses. Each frame, meaning the request body for one event, is sent ahead of the action it governs:

| Frame | Sent before |
| --- | --- |
| Prompt | inference starts |
| Tool call | any tool call in the model response runs |
| File | the file is stored |

Tool call frames need **Validate tool calls** on, and file frames need **Check files** on. The feature is limited to Claude Enterprise organizations.